The network team at a furniture retailer blocks outbound traffic by default. A developer who wants Claude to query the product-catalog MCP server has to file a firewall ticket and needs to know exactly what to ask for.

Deploying MCP tunnels on Claude Platform (research preview) with the Anthropic Helm chart requires outbound connectivity from the Kubernetes cluster to two destinations:

- `api.anthropic.com` on port 443, TCP.
- The tunnel edge on port 7844, both TCP and UDP.

Her ticket should name UDP explicitly for 7844, because the requirement covers both protocols. She also needs a Kubernetes cluster that she can deploy to with `helm` and `kubectl`, and the catalog MCP server must be running and reachable from that cluster.